In December 2023, a developer building a search feature over long manuals wants a small change that would stop his model from saying a document lacks an answer that is actually there.

Anthropic published one for Claude 2.1 on December 6, 2023. It added a single sentence to the start of Claude's response:

```
Here is the most relevant sentence in the context:
```

Anthropic tried this when it ran Gregory Kamradt's needle-in-a-haystack evaluation internally, a test that hides one sentence in a long document and asks a question about it. The addition raised Claude 2.1's score from 27% to 98%. Anthropic described the result as near complete fidelity throughout the model's 200K token context window. The placement matters for reproducing the setup: the sentence began Claude's response.